**Walkthrough: getting a fresh read on a draft inside a Claude project**

Omar has a Max plan and keeps a grant proposal in a Claude project. Each project has its own memory, and while he works there Claude normally uses it alongside his memory from chats outside projects. Today he wants a reaction to his new summary from a Claude that isn't drawing on what it remembers about him or the proposal.

On Claude Desktop, he starts a new chat in the project, clicks "+" in the message box, and clicks "Memory" to turn it off. The steps on the web are identical. He then pastes the summary as his first message. A crossed-out memory icon shows up next to the chat title, which confirms the setting, since chats with memory on carry no icon. Because the chat began with memory off, it uses neither his own memory nor the project's memory.

Halfway through, he wishes Claude had the remembered background after all. The setting can't be changed once a chat has started, so he opens a new chat and leaves memory on.

The order of steps also matters for voice mode. To begin a spoken chat without memory, he would turn memory off first and tap the voice button second.

A week later, in another chat in the same project, Omar asks, "Can you find our conversation about the summary?" Chat search is available on paid plans, and in a project it is limited to that project's conversations. The memory-off chat is still in his history, so Claude can find it. The reply carries a citation linking back to the original chat, along with the option to delete specific conversations.